A data analyst, Renée, moves her Claude Code conversations out of the way whenever she switches to a spreadsheet. Days later she sees their processes still alive on her laptop, although none of them has anything to do.

She has been backgrounding sessions, either with the `←` key or with `/background`. A background session is a full Claude Code conversation that continues without a terminal attached, and it appears in agent view, the research-preview screen opened with `claude agents`. Before v2.1.214, a session backgrounded in one of those two ways and left idle kept its process and the background service running indefinitely. Claude Code v2.1.214 began stopping the process of such a session once it was idle with nothing running, like any other idle session. Renée gets that behavior on v2.1.214 or later.